**Does Viewer access stop at the memory store itself?**

It does not. On Claude Models on Google Cloud (Anthropic managed), someone granted the Claude Viewer role (`roles/claude.viewer`) can open a memory store, fetch each memory in it, and go through its version history under `/v1/memory_stores/{memory_store_id}/memory_versions`. Google Cloud IAM checks the same permission for the store, for its `/memories` routes that use `GET`, and for its memory versions. That permission is `memoryStores.get`, and Viewer includes it just as User and Admin do.